Sofia's bike-rental app has Python functions that check availability and create reservations. At present she scans Claude's replies for keywords such as "book" and then guesses which function to run, which fails often. She wants Claude to work with her functions properly, including several calls in one conversation.

What she is after is tool use, and the Claude Academy course "Claude with Amazon Bedrock" devotes a 13-lesson module to it. The "Tool use" module teaches extending Claude with custom tools and functions. It has learners build apps with function calling, multi-turn tool interactions and batch tool calling, and it shows how to use built-in utilities. The course teaches designing and integrating custom tools using JSON Schema, so the basic JSON knowledge listed among its prerequisites applies directly to Sofia's work here.